**Marking up an image before sending it in a Code session**

A developer who wanted to point at a misaligned button in a screenshot could draw a shape around it and add a text label inside Claude Desktop, starting with the 2026-07-21 release. With the image staged in the Code composer, clicking it and opening the pencil gave access to a pen, shapes, text and colors, and the markup was done before sending. Claude Desktop v1.24012.0 introduced this capability as screenshot annotation.